**Q: commerce-agents delegates: any limit per turn? Where's it enforced?**

Delegate calls are capped per turn. In Anthropic's anthropics/commerce-agents, the function `_run_delegate` in `commerce_common/execution.py` holds them to `max_delegate_calls_per_turn`. A delegate is a `DelegateExtension`, the repo's one form of second model call.

The limit sits in code, in the same file as `BaseToolExecutor`. That matches the repo's rule that a cap belongs in the executor or the backend and is never left to prompt text alone. Keep it distinct from `max_tool_iterations` in `commerce_common/config.py`, which counts tool rounds: after that many rounds the runtime forces a round without tools.